Sofia has sent a one-off summarizing request with the `Compaction` param before. Moving her recipe-research agent to an automatic tool loop in Go, she copies the param into the runner's settings, and the first step fails with an error.

The Anthropic Go SDK's tool runner doesn't allow `Compaction` in its `Params`, because every request in the loop would then compact again. When it is set, the next `NextMessage()` or `NextStreaming()` call clears it and returns an error.

Inside a runner, compaction (replacing messages with a summary) is requested with a method call, with the `compact-2026-09-04` beta passed in `Betas`:

```go
runner.CompactBeforeNextTurn(anthropic.BetaCompactionConfigUnionParam{})
```

The method takes the same config as the `Compaction` field, so Sofia can move her existing value into this call.